`instructions` is the Claude Tag Slack channel setting that holds instructions for Claude, exposed as a read-only String under `items.settings` in the Anthropic Terraform provider's `anthropic_beta_claude_tag_slack_channels` data source. It differs from settings such as `enabled` or `model`, where the nearest settings level decides. Instructions add up: the text of every settings level that sets them is joined, broadest first. With `include_inherited = true`, `settings` shows what applies in the channel.

```hcl
data "anthropic_beta_claude_tag_slack_channels" "example" {
  slack_workspace_id = "T0123ABCD"
  include_inherited  = true
}

output "instructions" {
  value = data.anthropic_beta_claude_tag_slack_channels.example.items[*].settings.instructions
}
```